**Briefing: who is behind the Context7 plugin and what tools it offers**

**Ownership.** Upstash maintains Context7. The plugin is third-party software that appears in Anthropic's claude-plugins-official GitHub repository, under `external_plugins/context7`. Anyone looking for its source code, or for the full plugin with skills, agents and commands, will find them in a separate GitHub repository, upstash/context7.

**Stated purpose.** The plugin's README says that Context7 solves "a common problem with AI coding assistants: outdated training data and hallucinated APIs." Its described method is to pull current documentation and code examples directly from source repositories, so that the assistant is not relying on stale knowledge. This is the README's own account of the plugin.

**Tools.** Context7 makes two tools available to Claude Code.

| Tool | What it does | What comes back |
|---|---|---|
| `resolve-library-id` | Searches for libraries | Context7-compatible identifiers, plus the available versions |
| `query-docs` | Fetches documentation for a specific library | Documentation ranked by relevance to the user's question |

A Context7-compatible identifier is the name by which Context7 refers to a library. The identifier for Next.js, for example, is `/vercel/next.js`.

**How the two tools differ.** The `resolve-library-id` tool deals with which library is meant and which versions of it are available. The `query-docs` tool deals with content: it works on one specific library, and the user's question governs how the fetched documentation is ranked.